A legal ops lead reviews a dozen AI requests each month and wants every answer laid out the same way, so he can compare them quickly.

The use-case-triage skill of the ai-governance-legal plugin (anthropics/claude-for-legal) sets one format for each triage output. It opens with a work-product header that differs by the user's role, per the `## Outputs` section of the plugin config. The fields follow:

```
**USE CASE:** [State the use case as you understand it]
**CLASSIFICATION:** [APPROVED / CONDITIONAL / NOT APPROVED]
**Registry match:** [Direct match / Near match — [name] / No match]
**Reasoning:**
**Red lines triggered:** [None / List any that apply]
```

The registry is the team's list of AI use cases in its practice profile, and a near match names the entry it resembles. Reasoning runs 1-3 sentences. Red lines are the positions the team treats as an automatic no.